# Questions and answers: who acts after a Claude Code error, you or Claude?

**Claude Code says `git is not installed on this Mac`. What is my part?**
A step needed git and found only Apple's stand-in, `/usr/bin/git`, which Claude Code won't start. The developer tools that supply git are missing, so install them from Terminal:

```text
xcode-select --install
```

Finish the installation that this command starts before you retry in Claude Code. The text can turn up inside a longer message, so it may not be the first thing you read.

**An edit failed with `File is not valid UTF-8`, and the file has to stay in its current encoding. Who handles that?**
Claude can. Let it use a shell command that reads and writes the file's own encoding while keeping its other bytes, such as `iconv` or PowerShell's `Get-Content` and `Set-Content -Encoding`. For damaged UTF-8, a byte-level command like `LC_ALL=C sed` fits.

**What if I'd prefer that Claude's Edit tool work on that file?**
The file must become valid UTF-8 first, either by converting it or by fixing the invalid bytes in a file meant to be UTF-8. Then ask Claude to redo the edit. A complete replacement with new UTF-8 text requires deleting the file before Claude uses Write.

**The Artifact tool reported `a hook is configured for file edits in this session`. Must I respond?**
Claude tried a one-step update, a small file change included in an artifact publish, and Claude Code refused it. You needn't act if Claude then edited the file and published. If it stopped, ask for exactly that. A message that keeps returning calls for quitting and relaunching Claude Code, and one that survives the relaunch calls for turning off one-step updates.